A "knowledge skill," in Anthropic's Claude Tag analytics deployment in Slack, is a markdown instruction file that teaches Claude which tables to use and how the semantic layer is organized. Anthropic's data team said in August 2026 that its initial instinct had been to create this one skill and stop there. The team quickly determined that the approach would provide correct numbers but stop short of useful insights, because data consumers tend to ask open-ended, ambiguous questions that require knowing how an analyst would work with the data.